Holiday season is over at a toy manufacturer, and the temporary model choice on the #launch Slack channel should go away. The developer removes the field from her update payload, yet the channel keeps its override.

In the Claude Tag API (beta, available to Claude Enterprise organizations only), leaving a setting out of the `settings` object means that it stays unchanged. To clear it, so that the channel inherits it again, she sends it as `null` in Update Slack Channel:

```json
{"settings": {"model": null}}
```

The same rule applies to a workspace through Update Slack Workspace. For `instructions` there is a second route, because the API clears them when they are blank. Two cases follow their own rules and shouldn't be assumed to reset this way: the `reply_mode` setting, and a restricted pool in `environment_id`.